A candle maker adds up her accounting total, her online store total and her card processor total, and the result looks far bigger than her business feels. The growth-pulse skill in Anthropic's Small Business plugin is built to avoid that sum, because adding revenue across sources double-counts, sometimes by more than double.

The skill tells Claude to pick one source as the revenue source for each pulse (its growth brief) and to say which one it picked. When QuickBooks is connected, it wins. Payment processors such as Stripe and PayPal, and storefronts such as Shopify, then supply channel and product splits only. With her QuickBooks account connected, the revenue figure in her brief comes from QuickBooks, the brief says so, and Shopify's data serves only to break sales down by channel or product.